**Reading the "[Container]" log lines**

Two log lines followed a Claude API response in the Claude Cookbook's November 2025 expense agent, a Python program running on `claude-sonnet-4-6`. "[Container] ID" printed an identifier beginning with `container_`, in that run `container_011CVSAwq5J4vNPi3A4P2Rwh`. "[Container] Expires at" printed a timestamp, `2025-11-24 05:41:33.430636+00:00`. Together they said which environment was running the script Claude had written and when that environment would expire. The thing they describe is the code execution container that Programmatic Tool Calling (PTC) uses to run Claude's tool-calling code.